**Q: Am I right that the TypeScript MCP server for Managed Agents doesn't remember anything about my conversation between tool calls?**

Yes, the server is stateless. In the `managed-agents/mcp-server-typescript` quickstart from Anthropic's claude-quickstarts repository, the only piece of state is the `session_id`, which identifies a Claude Managed Agents session. The `create_session` tool returns it, and the frontend Claude (the one you chat with in Claude Desktop, Claude Code or claude.ai) holds on to it and passes it to every later call, such as `send_message` and `wait_for_idle`. The MCP server itself keeps no state of its own between those calls.